A developer prototyping a hotel-review summarizer has a cURL sample written for the Claude API. His company buys Claude through its Google Cloud project, and he wants to know which lines to edit.

A request to Claude Models on Google Cloud (Anthropic managed) differs from a Claude API request in three ways, and those are the edits a cURL sample needs:

1. **Base URL.** Replace `https://api.anthropic.com` with the project-scoped base URL. For the Messages API, the full address is:

```text
https://claude.googleapis.com/v1/projects/{project}/locations/global/workspaces/{workspace}/invoke/v1/messages
```

2. **Authentication.** Send an `Authorization: Bearer` header that carries a Google access token, and remove the `x-api-key` header.
3. **Workspace.** Put the workspace ID into the URL, as shown above. Don't send an `anthropic-workspace-id` header.

Once these changes are made, the body that holds the hotel reviews can stay as the sample had it.